Before answering, the wage-hour-qa skill (employment-legal plugin, Anthropic's claude-for-legal repository) has Claude check whether a legal research connector is reachable: Westlaw, CourtListener or a firm-configured research MCP. If none is configured or none returns results, Claude records that in the Sources line of the reviewer note, not in a standalone banner, and keeps `[model knowledge — verify]` tags inline. The skill warns that pinpoint cites (volume/page/subsection) carry the highest fabrication risk, that cites should be checked against Westlaw, CourtListener, the state agency's site or the firm's research tool, and that fabricated or misquoted citations in filings or formal advice have resulted in sanctions.